"Investment" is the title of the pricing part in the fallback proposal structure of the proposal-builder skill, which belongs to Anthropic's Small Business plugin. The skill says to break the price into lines that the customer recognizes as decisions. Options are not required, but when a proposal uses them they are to be presented as clearly labeled tiers, with the recommended tier named.